The environment key of a Claude Managed Agents self-hosted environment opens the work queue of that single environment and no other. It is produced in the Console with "Generate environment key" and supplied to the worker as `ANTHROPIC_ENVIRONMENT_KEY`. A secrets manager is the place to store it, and exposure calls for rotation, because Anthropic cannot fast-revoke a leaked key. Console-generated environment keys don't work on Claude Platform on AWS or on Claude Models on Google Cloud (Anthropic managed).